Work with a tight design spec (spec.md), a small blast radius and existing test coverage counts as routine. For such work, prompting the engineer on every edit can give way to a single plan approval, but this becomes the default only as four guardrails mature: a test suite Claude can run, hooks that stop unsafe actions, policy encoded as skills, and a well-tuned CLAUDE.md context file. "The AI-native SDLC playbook" from Anthropic calls this way of running Claude Code auto mode, or auto-accept.